A lab technician's Python tool pulls two kinds of items from a Model Context Protocol (MCP) server: sample lists in JSON and procedures in plain text. Everything arrives as a string, so her code can't loop over the sample lists.

Both are MCP resources, information exposed for inclusion in prompts, and each carries a MIME type that says how to parse it. The `read_resource` function in the Claude Academy course "Introduction to Model Context Protocol" branches on it, with `import json` at the top of the file:

```python
resource = result.contents[0]

if isinstance(resource, types.TextResourceContents):
    if resource.mimeType == "application/json":
        return json.loads(resource.text)

return resource.text
```

Here `result` is the server's reply to the read. A `types.TextResourceContents` marked `application/json` is returned as a parsed object, and in other cases the raw text is returned.